"Your day" is a group of skills in Anthropic's Sales plugin, and five of its members cover email, scheduling, logging and wrap-ups. `inbox-sweep` sorts unread customer emails by priority and drafts replies. `schedule-meeting` finds a time, drafts the invite, books it on the calendar and logs it to the CRM. `log-activity` logs a call, meeting or email to the right account, opportunity and contact. `end-of-day` closes out the day, including tomorrow's top three. `weekly-wrap` summarizes what closed, moved and slipped, and what's on deck Monday.